An office manager proofreads a report for a household with five accounts and a long trading history. How would she know if an account or part of a list had failed to come through?

The Schwab read rules in Anthropic's Claude for Financial Advisors plugin cover both gaps. Schwab tools that take several accounts list any account they couldn't read under `invalidAccounts`. Claude is told to say in `notes` which accounts those were, naming them by masked number, the shortened form such as `****1234`. It must never fill their fields from another account.

Some Schwab lists also come back one page at a time. Claude is to read every page before filling a field from the list, and to say in `notes` if a page couldn't be read. She should check `notes` for both.